# Timeline: Two Tracks in a /pre-meeting Run

In the `/pre-meeting` skill of Anthropic's Claude for Financial Advisors plugin, research and portfolio analytics follow separate sequences while the review document is prepared.

## Research track (for example Capital Group)

A topic is a market, economic, sector, portfolio-construction or planning subject that the meeting will turn on. A run covers up to three, searched without asking.

- **Once identity is confirmed:** topics the advisor named are dispatched in the same message as the parallel data pull. An open book-of-record question delays them until it is answered. If more than three were named, the first three go out and Claude says in chat which it left.
- **Once the pull is back:** a second dispatch, made before the document is written, fills the remaining slots with topics named in meeting notes, CRM notes or correspondence. A topic worked out from a figure doesn't qualify.
- **At the close:** topics past the three are offered, and a yes folds the entry into the file already written.

With no topic, the research platform isn't read.

## Analytics track (for example BlackRock Advisor Center), new portfolio

- **First:** all of today's positions go to the platform's security search in a single batched call.
- **If that search is refused or returns an error:** the build stops, because nothing can be keyed. Claude makes no request to save, including a deferred one, and proceeds as for a failed write. The closing chat message names the failed search as the reason the analytics are out.
- **If it succeeds:** Claude puts unresolved positions, and any agreement still needed for the save, to the advisor in one message.
- **Then:** the payload follows the platform tool's documentation, with 9-character CUSIP identifiers and fractional weights summing to 1.0 against a per-account value. Weights and market values are never mixed within an account.